**Q: We already have working code, and I'd love to see token use and error rates in LaunchDarkly. Is there a skill for adding that after the fact?**

Yes. The built-in-metrics skill in the LaunchDarkly plugin for Claude is designed for existing codebases. It instruments your code so that LaunchDarkly records config metrics, which include duration, tokens, success/error, and tool calls. Tokens and success/error are the two closest to what you're asking about. You can describe the goal to Claude in ordinary words, or invoke the skill directly using the plugin's slash-command pattern:

```
/launchdarkly:built-in-metrics
```